**Trying covered models in Claude Code without changing a production org**

A Claude Enterprise organization that runs Claude Code with zero data retention (ZDR) may want covered models (Mythos-class models and similar models Anthropic designates, which require 30-day retention) while leaving its production org unchanged for now. For that case, a separate sandbox org can be set up with Anthropic's help. Otherwise, the retention setting is changed directly through admin console controls that Anthropic is releasing, and the role that makes the change is the Primary Owner.